To ask Claude something about a project in VS Code, you type into the prompt box at the bottom of the Claude Code extension's chat panel and press `Enter`. Getting that panel on screen takes two actions: open a file (any file will do), then look at the editor's top right corner for an orange starburst and click it. That starburst is the Claude icon.